`tools` and `disallowedTools` are the two fields that restrict which tools a Claude Code subagent can use. Both go in the YAML frontmatter of the subagent's definition: `tools` sets the tools to give it, and `disallowedTools` names tools to remove. A tool listed in both fields is removed. This definition uses `tools`:

```yaml
---
name: safe-researcher
description: Research agent with restricted capabilities
tools: Read, Grep, Glob, Bash
---
```